**Three accepted values for `agent` in CreateSession**

In Claude Managed Agents (beta, header `anthropic-beta: managed-agents-2026-04-01`), `agent` tells a new session which stored agent definition to run. The field is required and comes in three forms. A plain string ID is shorthand for the agent's latest version. An object of type `agent` carries `id` and `version`. An object of type `agent_with_overrides` carries `id`, an optional `version`, and settings that are replaced for that session only.

```json
"agent": "agent_abc123"
```

```json
"agent": { "type": "agent", "id": "agent_abc123", "version": 4 }
```

```json
"agent": { "type": "agent_with_overrides", "id": "agent_abc123", "system": "Answer briefly." }
```